**`/requesters` compared with `/connector_requests`**

`GET /v1/organizations/connector_requests/{directory_connector_id}/requesters` yields one entry for each time a current member asked for a connector. The paths above it count differently: `GET /v1/organizations/connector_requests` and `GET /v1/organizations/connector_requests/{directory_connector_id}` give one entry per requested connector, with who decided and a status of `pending`, `approved` or `denied`. Only current members' requests appear. These endpoints are in the Admin API's Connectors API, a Claude Enterprise beta that needs `anthropic-beta: ce-connectors-2026-09-16` and isn't available with HIPAA readiness enabled.